**Proving that a write guard really works**

Before handing a query helper to the reporting team, Aisha, a QA engineer, wants evidence that it refuses to change data. So far she has only seen it run harmless lookups, which shows nothing about the guard.

Her helper is a Claude Code subagent with a `PreToolUse` hook, a script that runs before each Bash tool call and blocks commands containing common SQL write keywords. The test is to ask the subagent to run an `UPDATE` statement. Three things should follow: the script exits with code 2, Claude Code blocks the command, and the subagent sees the message the script wrote to stderr, such as `Blocked: Only SELECT queries are allowed`.

If nothing is blocked on macOS or Linux, Aisha checks that the script is executable. A passing test covers only the listed keywords, so the subagent should still connect with a read-only database user.